How long an Access Transparency event is kept depends on where you read it. In one place the period is 6 years, because events there follow the retention of the Compliance API Activity Feed. In the other there is no expiry, and you cannot remove or edit an entry, since its endpoints only support reading. That second place is the transparency log, the beta, cryptographically signed record that Anthropic maintains for each organization with Access Transparency enabled.